**Q: I already have the ID of a local session. Which Claude Compliance API call fetches just that one?**

Send a GET request to the local sessions path with the ID as the last segment:

```http
GET /v1/compliance/apps/sessions/local/{local_session_id}
```

The Claude Compliance API calls this endpoint "Retrieve a local session", and it returns one local session, the one named by `local_session_id`. Two neighboring endpoints do different jobs. Without the ID, `GET /v1/compliance/apps/sessions/local` lists local sessions across the organizations the key may read. With `/messages` added after the ID, the call reads that session's transcript.